**Is Claude in Chrome basically just chat in a sidebar? I assumed it was cheap on tokens.**

On Claude Enterprise, the Claude in Chrome side panel runs as a Claude Cowork session. Cowork is the agentic surface where Claude carries out multi-step tasks, and it is higher in token intensity than core chat. A multi-step browsing task in Chrome therefore consumes tokens like other Cowork agentic work, which can include significant intermediate usage that the user doesn't see.

Since it runs on Cowork, admins manage it under Organization settings > Cowork. For reporting, Claude in Chrome is still listed as a separate product in Analytics, the spend export, and the Analytics API.